# Worked example: tracing hook events through one Claude Code session

Hook events are the points in Claude Code's lifecycle where user-defined hooks run. This trace follows a developer through a short session and names selected events along the way.

1. The session opens and the project's CLAUDE.md enters context. `InstructionsLoaded` fires, and it fires again if a `.claude/rules/*.md` file is lazily loaded later.
2. She submits a prompt. `UserPromptSubmit` fires before Claude processes it, as it also does on turns Claude Code starts on its own. A typed command that expands into a prompt fires `UserPromptExpansion`, which can block the expansion before it reaches Claude.
3. Claude's reply appears, and `MessageDisplay` fires while the text is displayed.
4. Claude executes `cd`, which fires `CwdChanged`. She then runs `/add-dir`, which fires `DirectoryAdded`; the SDK `register_repo_root` control request does the same.
5. Claude creates a task via `TaskCreate` (`TaskCreated`) and spawns a subagent (`SubagentStart`). The subagent finishes (`SubagentStop`) and the task is marked as completed (`TaskCompleted`). With an agent team, `TeammateIdle` fires when a teammate is about to go idle.
6. During a tool call, an MCP server asks for her input, and `Elicitation` fires. She answers, and `ElicitationResult` fires before the response returns to the server.
7. She edits a settings file in another editor, which fires `ConfigChange`.
8. Claude Code sends her a notification, and `Notification` fires.